**If the QuickBooks employee list returns real people but readiness says "not ready," the skill still shouldn't stage payroll. Do I have that right?**

Yes. Trap 7 of the QuickBooks report traps file in Anthropic's Small Business plugin tells skills to read both `qbo_payroll_get_company_payroll_readiness` and `qbo_payroll_get_employees`. The roster comes from the employee list, because that is the call that returned rows. Staging a payroll run is nonetheless forbidden while readiness says not ready, whatever the list shows. Skills are also told to give the owner both answers in one line so that the contradiction is on record, and to raise the issue with the connector and not work around it.